Two partners at a bike repair shop both had QuickBooks working with Claude before. Marcus used the older QuickBooks connector, and Lena uses QuickBooks Labs. They want to move to the newer setup and are unsure whether their earlier sign-ins carry over.

The newer setup is the Intuit QuickBooks plugin for Claude, which uses a new Intuit QuickBooks connector, adds bookkeeping skills, and lets Claude read and update the general ledger (the main record of a business's transactions). For Marcus, the move takes two actions: add the plugin, then sign in with his Intuit account. Lena, as a QuickBooks Labs user, needs to sign in again. Both find the plugin under Plugins at claude.ai/plugins by searching for "QuickBooks." It is available in the United States on web and desktop; on a Team or Enterprise plan, an Owner or Primary Owner must add the plugin and connector first.